**Newbie here. When I run the login tool for self-hosted Claude Managed Agents, do I type my password in the shell and then paste a token into some config by hand?**

No on both counts. `cma-server-admin login` opens your identity provider's sign-in page in a browser, and you authenticate there. Once that finishes, the command writes a profile for the `ant` CLI itself, under the name `cma-server`.

```bash
./cma-server-admin login https://cma.example.com
```

That profile lets you use `ant` against the self-hosted server under your own identity. One step remains afterward: set `ANTHROPIC_BASE_URL` in your terminal to the URL that you logged in with. If the variable is missing, `ant` can send a request to `api.anthropic.com` even when you pass or activate the profile.